**Q: Are the reference themes in FRONTEND_AESTHETICS_GUIDE.md all IDE color schemes? That seems narrow.**

They aren't. IDE/terminal themes are only one of three groups in the `<use_interesting_themes>` block of this guide, which sits in Anthropic's archived repository `anthropics/riv2025-long-horizon-coding-agent-demo`. The other two groups have four entries each:

- Cultural aesthetics: Cyberpunk, Solarpunk, Vaporwave and Dark Academia
- Design movements: Y2K, Brutalism, Memphis and Swiss International

All of them are offered to Claude as reference themes for inspiration when it generates a frontend. The block tells Claude to draw from established design languages like these and combine them in unexpected ways to create distinctive interfaces.